**I've never written an MCP server. Is there something that can hold my hand through it inside Claude Code?**

Yes. Install the official `mcp-server-dev` plugin in Claude Code. It guides you interactively through three stages of making an MCP (Model Context Protocol) server: building it, testing it, and packaging it. The plugin draws on Claude's own documentation as its reference while it helps you. You can find it in the `anthropics/claude-plugins-official` repository on GitHub, at https://github.com/anthropics/claude-plugins-official/tree/main/plugins/mcp-server-dev. An MCP server is what gives Claude access to your product or data, and users see it as a connector.